`privilege_posture` is a header field written by the `/chronology` skill in the litigation-legal plugin of Anthropic's claude-for-legal repository. It records which option the user chose at the skill's privilege gate, in this form:

```
privilege_posture: A-cleared | B-mixed | C-aborted
```

The three values correspond to all sources cleared, mixed or not yet screened, and abort to screen first. For B or C, Claude is also told to record a brief rationale.